**Image sizes that computer use accepts on Claude Sonnet 5**

Computer use is the Claude Platform capability in which the model carries out tasks on a computer, working from images that the developer sends. On Claude Sonnet 5 it functions across a range of resolutions, and the upper bound is 2576px / 3.75MP. Two numbers are worth keeping apart: 2576px / 3.75MP is the most that is supported, while 1080p is the size that Anthropic's internal computer use testing found to give a good balance of performance and cost.